# Workspace Rate Limits and Their Inheritance in the Claude API

In the Claude API, an organization has rate limits, and a workspace can store its own value for a given limiter in place of the organization's. That stored value is called a workspace-level override. The List Workspace Rate Limits endpoint reports a workspace's limits:

```
GET /v1/organizations/workspaces/{workspace_id}/rate_limits
```

The single path parameter, `workspace_id`, is the ID of the workspace to inspect.

## Two views of the same workspace

The boolean query parameter `include_inherited` selects what the listing covers. It defaults to `false`, and in that mode the endpoint returns only the groups and limiter types that carry an override.

With `include_inherited=true`, the listing widens to every group that has organization-level limits and that the workspace can see. Groups with no override at all are included. For each group, the inherited values appear next to the workspace's own overrides.

## One entry per group

The response holds a `data` array of WorkspaceRateLimit objects. In the default view there is one object for each group with at least one override. In the inherited view there is one for each visible group that has organization-level limits. Every object has six fields: `type` (always `workspace_rate_limit`), `group`, `limits`, `models`, `rate_limit_id` and `workspace_id`.

## Telling the values apart

Because the inherited view mixes two kinds of values, each item in `limits` carries a `source` object. Its `type` is `workspace` when an override is stored. It is `organization` when no override is stored and the organization's value applies. The `organization` source appears only in responses requested with `include_inherited` set to `true`, so every value in a default response is an override.